Take $200 of usage at the prices listed at claude.com/pricing#api and a hypothetical negotiated discount of 15 percent. The fees owed are $170, and the marketplace receives a quantity of 17,000 units where an undiscounted customer would have 20,000. Each unit still costs one cent. The unit is the Claude Consumption Unit (CCU), fixed at $0.01 USD on Claude Platform on AWS and Claude in Microsoft Foundry, where discounts shrink the metered count at the token-to-CCU conversion and never the unit price.